The founder of a restaurant group realizes that her best marketer spends most of the week correcting franchisees' flyers. She wonders what she would gain, beyond savings, if that checking took care of itself.

Chelsey Susin Kantor, co-founder of brand.ai, put the gain in terms of where resources go. In Anthropic's case study on brand.ai, she said: "Now you can focus those dollars and humans' energy on growing the brand rather than policing it." Her point rests on what the company's Claude-powered platform does. According to the case study, it automates routine brand management tasks, which frees creative teams to focus on strategic work and removes the exhausting overhead of manual brand management. The dollars she mentioned refer to enterprise clients, whose brand compliance costs the case study says fell from $5M annually to a fraction while consistency improved.